**A plugin can vanish for members mid-scan**

With content scanning enabled in Claude Enterprise, members can lose access to a plugin while a new version is being scanned, and can remain without it if the scan fails. This can happen with a version that goes live right away instead of being held for its scan result. Going live right away, or being "served at once", is the normal outcome when the version is uploaded through the Plugins API to an organization-owned plugin whose `served_version_pinned` is `false`.